**So I generated certs with openssl for my MCP tunnel, the files are sitting right there in `data/`, and the proxy container can't open `tls.key`. What did I miss?**

Check the file permissions. In the manual Docker Compose install of MCP tunnels on Claude Platform (research preview), you create the key on the host, so the file is host-owned. The `mcp-proxy` container runs as the non-root UID 65532 and sees the key through a bind mount of `data/`. Unless the world-read bit is set, that user can't open the file.

From `mcp-tunnel/`, run:

```bash
chmod 644 data/tls.key
```

This step belongs right after signing the server certificate. The Compose setup is one reference approach, and adapting it to your organization's security requirements is your responsibility.